The `--close` argument of the `/gaps` skill, in Anthropic's regulatory-legal plugin (Regulatory Counsel, claude-for-legal repository), closes a tracked regulatory gap. It is followed by the gap's identifier:

```
/gaps --close GAP-ID
```

Run this way, the skill tells Claude first to read the plugin's gap tracker file, `gap-tracker.yaml`, and then to mark the named gap closed with a resolution note.